# How the reference Stop hook works on Claude Code self-hosted runners

A self-hosted environment runs Claude Code cloud sessions on your own infrastructure through a runner process that you deploy. The feature is in public beta on Team and Enterprise plans. Anthropic-hosted sessions include a `Stop` hook, which runs when Claude finishes responding and prompts it to commit and push, but the runner does not install one. The reference script `stop-hook-nudge.sh` fills that gap.

The script nudges Claude when the project directory holds uncommitted changes or unpushed commits. Pushing protects the work when an idle session is released, and it puts the branch on the remote so that the **Create PR** button on claude.ai/code becomes active.

Claude Code passes the hook's JSON payload on stdin. To nudge Claude, the script writes `{"decision":"block","reason":"..."}` to stdout. To let Claude stop, it writes nothing.

When Claude Code invokes the hook again after a block, it sets `stop_hook_active` to `true` in the payload. The script checks for that first, which limits it to one nudge per turn:

```sh
in=$(cat)
case "$in" in *'"stop_hook_active":true'*) exit 0 ;; esac
```

The match depends on the harness emitting compact JSON with no space after the colon. If you need a check that tolerates whitespace, use jq.

Next, the script inspects the directory named by `$CLAUDE_PROJECT_DIR` and leaves quietly in two cases where asking for a push makes no sense:

```sh
d="$CLAUDE_PROJECT_DIR"
git -C "$d" rev-parse --git-dir >/dev/null 2>&1 || exit 0
[ -z "$(git -C "$d" remote 2>/dev/null)" ] && exit 0
```

The first `git` line exits when the directory is not a git repository, and the second exits when the repository has no remote.